A plugin can get through the submission form for the Claude plugin directory and still have its version refused afterward. This happens when the scan, which checks the plugin's files again after submission, turns the version down. The refusal lasts until the problem is fixed or an appeal is won. The developer portal's validation report flags such findings ahead of time: their result is "Refused after you submit", and they are marked **Will be refused**.